A return value of `None, None` from the SQL retry loop in the Claude Cookbook's Text to SQL guide (September 23, 2024) means that no generated query executed within the allowed tries. A success ends the loop early and hands back `sql, result`, the working query and its output. Three tries are allowed unless the caller changes the limit to suit the use case and performance needs. In the guide's Python code, that limit is the `max_attempts` parameter:

```python
def generate_prompt_with_self_improvement(query, max_attempts=3):
```